CrowdStrike Charlotte AI, an agentic security analyst powered by Claude, has three groups of users named in its Claude Marketplace listing: SOC (security operations center) teams, threat hunters and IT admins. The listing says the product lets these teams automate workflows across the security lifecycle, and that it orchestrates response actions across their security stack.